Opus, Sonnet and Haiku models each suit a different kind of work in Claude. Opus models are built for tasks that need close reading and a finished file at the end. Sonnet models are the everyday choice for drafting, planning and back-and-forth on an idea, such as a lesson idea. Haiku models are the quick option for a fast answer or a simple rewrite. Where the input is a dense page image and the output is a set of documents, Opus 5.5 is the fit.